**Q: Some of our customers don't use our app at all. They buy Claude API access from us. Does their EFS profile on Google Cloud need anything special?**

Yes, one setting changes. The standard onboarding steps for Enterprise Frontier Safeguards (EFS, in beta) on Claude Models on Google Cloud (Google managed) assume a new end customer who uses your product and your bucket. For an end customer who buys API access from you, create their user profile, the record that identifies them on each request, with `access_type` set to `passthrough`.

The field's spelling depends on the SDK language. Java and PHP use `accessType`, C# and Go use `AccessType`, and the name is otherwise `access_type`. The value is `passthrough` in each case.